**Cleaning up a session that still has workflow runs**

Before archiving or deleting a Claude Managed Agents session (beta), close out its workflow runs, the background executions of programs its agent wrote. Have the agent stop them or let each one end, wait for the session to be `idle`, and make the request then. An `idle` status alone isn't enough, because the session's status doesn't protect the request while a run remains open. Sent too early, the request might go through or might fail with 400, in which case `error.details.error_code` can be `"workflow_run_open"`.